A research-assistant product lets customers choose a Claude model from a dropdown. Some of its tools run simulations for minutes, and the developer keeps a hand-written list of models that can carry on the conversation meanwhile. Each model release makes the list stale.

The behavior in question is async tools on the Messages API, where a slow call gets an immediate `tool_result` with `status: "running"` and its outcome follows later. Claude Opus 4.8 and newer models support it, and an older model returns a 400 error for a request that uses it. On the Claude API, the application can check in code before sending anything: read the model's `capabilities.async_tools.supported` value from the Models API. That lookup is the way to verify a newly released model that the developer's list doesn't cover yet.